**Q: What does Notion's Meeting Intelligence skill produce, and what happens step by step?**

It produces two documents, an internal pre-read and an external agenda. Anthropic's December 2025 article on skills and Model Context Protocol (MCP) servers lays out five steps shared between the skill and a Notion MCP connection:

1. The skill identifies relevant pages to search, including projects, previous meetings and stakeholder info.
2. The MCP connection searches and retrieves content from Notion.
3. The skill structures the internal pre-read and the external agenda.
4. The MCP connection saves both documents to Notion, organized and linked.
5. The skill ensures the outputs match formatting standards.

The article labels the three skill steps discovery, orchestration and performance.